# Five mistaken assumptions about images on the Claude API

**"An animated GIF shows Claude the motion."** It does not. Animations are unsupported, and only the first frame is used. The accepted formats are JPEG, PNG, GIF and WebP, declared as `image/jpeg`, `image/png`, `image/gif` and `image/webp`.

**"A follow-up question must attach the old pictures again."** Images from earlier turns stay available through the conversation history that each request resends. A later `user` turn on Claude Opus 5.6 can add new images and ask "Are these similar to the first two?" without copying the earlier ones into its own content.

**"High resolution needs a beta header."** Claude 4.7 and later models get it automatically: a 2,576 px long edge and 4,784 visual tokens (28×28-pixel patches). Every other model uses the standard tier, with 1,568 px and 1,568 tokens.

**"An image above the model's resolution limit always fails."** By default it is scaled down to the largest size that fits the tier, keeping its aspect ratio, which also caps token cost. Setting the image block's `transformations` field turns this into an error. One case always fails: screenshots and zoom images returned in a `tool_result` to the computer use or browser use toolsets get a validation error when oversized, so the application must resize them first.

**"More pixels are always worth sending."** A high-resolution model can spend up to roughly three times the visual tokens of a standard-tier model on the same image. That fidelity serves computer use, screenshot understanding and dense documents. For other work, downsample first, which also lowers latency and simplifies coordinate-based workflows.